**Tracing Claude API calls from Java without passing options to the client**

An ordinary `AnthropicOkHttpClient.fromEnv()` client can be traced with no tracing options in its construction, provided a global OpenTelemetry setup is in place ahead of the first call that should be traced. Given a built `tracerProvider`, the program registers it and then makes its Anthropic Java SDK calls:

```java
OpenTelemetrySdk.builder()
    .setTracerProvider(tracerProvider)
    .setPropagators(ContextPropagators.create(W3CTraceContextPropagator.getInstance()))
    .buildAndRegisterGlobal();

var client = AnthropicOkHttpClient.fromEnv();
// ... make calls ...
```

Global registration is performed by `buildAndRegisterGlobal()`.